Server4Agent is a plugin in the Claude marketplace whose stated job is to publish the apps that an AI builds. Its listing names five kinds of output that it can put online: web pages, sites, APIs, bots and scheduled jobs. According to that listing, each of these goes live at its own URL, hosted on a server that keeps it running.